**"No file checkpoint found for this message": causes**

"No file checkpoint found for this message" is a Claude Agent SDK file checkpointing error. It means that checkpoint data doesn't exist for the user message UUID given as the restore point. The common causes are:

* File checkpointing wasn't enabled on the original session, meaning `enable_file_checkpointing` (Python) or `enableFileCheckpointing` (TypeScript) wasn't set to true.
* The session wasn't properly completed before the attempt to resume and rewind.
* The UUID came from a user message that carries a tool result, and such a message isn't a checkpoint.